**Unrecognized `crossSessionInbound` values in Claude Code**

`crossSessionInbound` accepts only `"accept"`, `"hold"`, or `"refuse"` for handling messages from other Claude Code sessions. Given any other value, Claude Code warns you and then handles it by source. In a user, project, local, or `--settings` file, the value counts as a `hold` in that file; messages are still refused if your other settings result in `refuse`. Fixing or removing the value clears the hold. In managed settings, the value counts as `refuse` until an administrator fixes it.